**Our shortlist of Claude API cost levers is numbered 1 to 5, and the team read it as a sprint plan. How should I label it?**

Label it as ranked by savings ceiling, and state that it isn't the order of application. The ranking shows where the largest possible savings sit, with the profile evidence behind each number. The sequence for applying changes stays fixed whatever the ranking says. Free wins come first: prompt caching, input hygiene, loop hygiene, output hygiene and batch processing, which lower cost without lowering output quality. Tradeoffs come last: budgets, effort, model choice and multi-model architectures, since each changes what the model can do. A model switch ranked number one still waits until the free wins are in.